**If Claude asks for several tools at once and one fails, I just send back the ones that worked, right?**

No. Every `tool_use` block in `response.content` gets a `tool_result`, whether the call succeeded or failed. With the Anthropic Python SDK, loop while `response.stop_reason == "tool_use"`, append the assistant's content, append all results in one user message, and call the Claude API again with the same `tools`. `run_tool` below is your own dispatcher:

```python
while response.stop_reason == "tool_use":
    tool_results = []
    for block in response.content:
        if block.type == "tool_use":
            try:
                result = run_tool(block.name, block.input)
                tool_results.append({"type": "tool_result", "tool_use_id": block.id,
                                     "content": json.dumps(result)})
            except Exception as exc:
                tool_results.append({"type": "tool_result", "tool_use_id": block.id,
                                     "content": str(exc), "is_error": True})

    messages.append({"role": "assistant", "content": response.content})
    messages.append({"role": "user", "content": tool_results})

    response = client.messages.create(
        model="claude-opus-5-6",
        max_tokens=1024,
        tools=tools,
        messages=messages,
    )
```